# How to Pre-validate Companies for an S&P Global Funding Digest

The funding-digest skill, part of the partner-built S&P Global plugin in Anthropic's anthropics/financial-services repository, builds a one-slide summary of recent funding rounds. Its Rule 0 comes before any funding query: every identifier (the name or ID used to look up a company) goes through `get_info_from_identifiers` first. The skill says this one step prevents the majority of empty-result issues.

**1. Send all candidates in one call.** The skill says `get_info_from_identifiers` handles large batches well, so the whole candidate list is submitted together and triaged before any funding tool is called.

**2. Check whether each identifier resolved.** An empty response or an error means that the name doesn't exist in S&P Global. Retry with the alias from the skill's `references/sector-seeds.md` file, with the legal entity name, or with the `company_id` directly.

**3. Read the `status` field.**

| `status` | Meaning | Action |
|---|---|---|
| `"Operating"` | Safe to query | Query for funding rounds |
| `"Operating Subsidiary"` | Exists but is owned by a parent, and returns zero funding rounds | Mention in the digest as context (e.g., "acquired by [Parent]") and do not query |
| Any other value (e.g., closed, inactive) | No longer operating | Historical data may exist, but there is no new activity |

**4. Skip subsidiaries in funding queries.** Rule 2 explains the second row. The capital events of divisions and wholly-owned subsidiaries are tracked at the parent level, so these companies have no rounds of their own. The skill's examples are DeepMind under Alphabet, GitHub under Microsoft and BeReal under Voodoo. Besides the status value, `references/sector-seeds.md` flags known subsidiaries with warnings.